# Decision guide: where to look when a Claude for Android action fails

Claude for Android can act through the phone's own apps, for example to create calendar events or set alarms and timers. When an action fails, the symptom tells you whether to inspect the phone's app, Android's settings, or Claude itself.

| Symptom | What to check |
|---|---|
| No permission prompt appears | The app that Claude needs permissions for is installed and set up; Claude has the required permissions under Settings > Apps > Claude; the Android OS is up to date |
| A calendar event doesn't open correctly | A calendar app is installed; your preferred one is the default for calendar events; it is up to date |
| An alarm or timer isn't created | The Clock app is enabled and up to date; "Do Not Disturb" settings aren't preventing alarms |

**Match the update to the symptom.** A missing permission prompt points to the Android operating system, a calendar problem points to the calendar app, and an alarm or timer problem points to the Clock app.

**If the action works but behaves differently than on another phone,** consider the device. Some features may vary depending on your specific Android version and device manufacturer.

**If the symptom isn't listed, or the checks don't resolve it,** turn to Claude itself. Restart Claude for Android, or update it to the latest version from the Google Play Store. These two steps are the general fixes for issues with any of the Android app integrations.